**Q: I'm fairly new to the Zoom Meeting SDK on Linux. I assume error constants keep their names and optional join fields stay optional when the SDK gets updated. Is that safe to count on?**

Neither assumption is safe, according to the Meeting SDK Linux guide in the partner-built Zoom plugin (anthropics/knowledge-work-plugins). It counts both cases as common breaking changes.

Enum values can be renamed. The guide's example is `SDKERR_NORECORDINGINPROCESS` becoming `SDKERR_NO_RECORDING_IN_PROCESS`, and the fix is to map the old names to the new ones.

Fields can also become required. Here the example is `app_privilege_token`, a join parameter, becoming mandatory, which you handle by adding it to your config.